**`plugin_marketplaces.update` in the Python SDK**

`client.organization.plugin_marketplaces.update()` changes exactly one thing on an organization-owned plugin marketplace: `default_installation_preference`, the installation setting inherited by plugins that have no organization-wide one. The field must be supplied on every call, and no other marketplace field can be updated this way. Clearing it is impossible, because `null` cannot be written back once a default exists; claude.ai follows the same rule. The method is part of the Plugins API for Claude Enterprise organizations and uses the `write:plugins` scope.

```python
client = anthropic.Anthropic()

marketplace = client.organization.plugin_marketplaces.update(
    "marketplace_01Lp8uM5qS1yG6tV3aW4kQ7r",
    default_installation_preference="available",
)
print(f"id: {marketplace.id}")
```